Plan mode in Claude Code is the recommended place to start for any change that touches multiple files, such as a refactor. In this permission mode, Claude proposes its changes and waits for your approval before anything is altered, which builds trust in what it will do. On your next refactor, press Shift+Tab until "plan" shows and then describe the change.